# Pull request review: a disappearing reminder in a Claude Sonnet 5.6 tool loop

This Python change builds the `messages` list for a Claude API agent on Claude Sonnet 5.6. It adds a reminder to each turn and removes the previous one:

```python
if previous_reminder is not None:
    previous_turn["content"].remove(previous_reminder)
reminder = {"type": "text", "text": "Run the tests before finishing."}
messages[-1]["content"].append(reminder)
```

**Blocking comment: the deletion breaks prompt caching.** The cache matches on exact prefix bytes. Removing last turn's reminder rewrites history that was already cached, so inject-then-delete invalidates the cache.

**Preferred fix (beta).** Send the reminder as a turn-scoped system message carrying `clear_at: "next_user_message"`, and never remove it from the transcript. The request needs the `mid-conversation-system-clear-at-2026-08-21` header. Support matches that of mid-conversation system messages: Claude Opus 4.8, Opus 5, Opus 5.5, Opus 5.6, Fable 5, Fable 5.1, Fable 5.2, Mythos 5, Mythos 5.1, Mythos 5.2, Sonnet 5.5, Sonnet 5.6 and Haiku 5.5.

**Fix without the beta.** Drop the two removal lines. Place the text block after the `tool_result` blocks in the user message and let earlier copies remain:

```python
messages[-1]["content"].append(
    {"type": "text", "text": "Run the tests before finishing."}
)
```

**Note for follow-up work.** Reminders are one of several changes that can travel in `messages[]` behind the cached prefix. Tool definitions, system prompt content and `effort` have such forms too. Support for one form says nothing about the others, because each has its own model list and its own beta-header requirement, so check them individually before relying on one.